**I have an access token but no refresh token. Is `refresh` required?**

*Setting up an `mcp_oauth` credential in a Claude Managed Agents vault. I figured Anthropic renews every OAuth token automatically anyway.*

Renewal happens only when the credential includes a `refresh` block. That block is what enables auto-refresh, and its `token_endpoint` is the URL where Anthropic posts the OAuth `refresh_token` grant. The block is optional: with just an access token and no refresh capability, omit `refresh` entirely. The credential then works until the access token expires, and at that point the agent loses access to the MCP server. If the server gives you a refresh token, include `refresh` with `refresh_token`, `client_id`, `token_endpoint` and `token_endpoint_auth`.